`AnthropicBedrock` is the client class of the Anthropic SDK for AWS Bedrock, the TypeScript and JavaScript library published as `@anthropic-ai/bedrock-sdk`. An instance of the class is the object through which code accesses the Claude API via AWS Bedrock. It is a named export, so the import uses braces:

```js
import { AnthropicBedrock } from '@anthropic-ai/bedrock-sdk';

const client = new AnthropicBedrock();
```

Constructed without arguments like this, the client assumes that AWS credentials are already configured in a way the AWS Node SDK recognises.